A growing design agency has decided to open a team abroad, and its employment counsel needs to start planning now and keep the plan current as months pass.

In the Employment Counsel Plugin (`employment-legal`), part of Anthropic's anthropics/claude-for-legal repository, two skills handle international expansion:

```
/employment-legal:expansion-kickoff [country]
/employment-legal:expansion-update [country]
```

Counsel substitutes the country's name for `[country]`. The `expansion-kickoff` skill starts international expansion planning for a new country, and `expansion-update` updates an expansion tracker that is already in progress.

The detailed frameworks and templates sit elsewhere, in two reference skills named `international-expansion` and `internal-investigation`. The per-mode skills, which are the individual commands such as these two, load the reference skills as needed. Because this is a new jurisdiction, the plugin's README also requires outside counsel engagement before country-specific legal advice is produced.